**An exception to OAuth among Zoom REST API product areas**

Most Zoom REST API product areas follow standard OAuth-centric authentication paths, but one area documented in the partner-built Zoom plugin for Claude takes a different route. Its notes say: "Auth uses Build-platform JWT, which differs from the standard OAuth-centric paths in most REST API product areas." The area in question is AI Services / Scribe, covered by the plugin's "Zoom AI Services API" reference in Anthropic's knowledge-work-plugins repository. JWT stands for JSON Web Token.